To read what each RBAC Role grants for a Connector, a Claude Enterprise organization needs a key with one of three scopes. On an Admin API key, `read:connectors` works and so does `read:org_audit`. On a Compliance Access Key the scope is `read:compliance_org_data`, and it stops being accepted if the Compliance API is not enabled. These are the credentials for the List Connector RBAC Roles endpoint in the beta Claude Connectors API.